A bakery chain writes to Luis with a screenshot: its Claude Console shows his inventory app as Linked. Yet every request that Luis bills to the chain comes back with a 403 error. He had generated a fresh profile ID after the chain finished linking.

Linked billing (beta), which bills a customer's Console organization for requests that a platform runs, attaches the link to a specific user profile. The platform must use the same user profile ID to start the link and to make that customer's requests. A customer-paid request naming a profile with no link is refused with a 403, even when the customer's Console shows Linked. Luis should send the original ID. Mixing up IDs can also misdirect charges: a customer-paid request that names another of his customers' profiles is billed to that other customer.